Actions taken in Slack can still strip channels and workspaces from Claude Tag: a deleted Slack channel leaves Claude Tag as well, and an uninstall of Claude's Slack app can disconnect a workspace and delete its data. Claude Tag read-only mode allows both. What it refuses is disconnecting a workspace or Enterprise Grid in claude.ai and removing a channel from Claude Tag. The channel refusal has one exception, a channel whose setting stops the Claude Tag API (beta, Claude Enterprise organizations only) from removing it.